If the agent's first fix for the `slugify()` bug is incomplete, CI (continuous integration) fails and returns a pytest traceback. If `slugify()` has no docstring, a mock reviewer-bot blocks the merge. Both obstacles were planted deliberately, and they are the two recovery points in the mock maintainer workflow at `managed_agents/example_data/orchestrate` in the anthropics/claude-cookbooks repository, which serves the Claude Managed Agents cookbook `CMA_orchestrate_issue_to_pr.py`.